Writing `new Anthropic()` in a TypeScript file works only once the class has been installed and imported. The class is the client for the Claude API, and it ships as the default export of an npm package. Running `npm install @anthropic-ai/sdk` adds that package to the project, after which a default import at the top of the file brings the class into scope: `import Anthropic from "@anthropic-ai/sdk";`.